A technical lead at a software agency reads the Zoom Contact Center guidance in a Claude plugin and wants to know what it was checked against before she lets her team rely on it.

The answer is in `samples-validation.md`, a reference file in the contact-center skill of the partner-built Zoom plugin for Claude, kept in the anthropics/knowledge-work-plugins repository. The file records lifecycle and architecture checks against five references. Three are web samples on GitHub:

- https://github.com/zoom/ZCC-Zoom-App-Advanced-Sample
- https://github.com/zoom/zcc-javascript-quickstart
- https://github.com/zoom/zcc-nextjs-sample

The other two are native packages: `ios-zccsdk-5.2.0.zip` for iOS and `android-zccsdk-5.2.0.zip` for Android. The lead can therefore tell her mobile developers that the native packages used in the checks carry 5.2.0 in their names, and she can give her web developers three repositories to open.